A head of product has set up uploaded research, data connections, a playbook and helper agents for Claude, and she asks what each piece does once a question is sent.

Anthropic's "Skills explained" guide traces one request through its example research agent: "Analyze how our top three competitors are positioning their new AI features and identify gaps we can exploit". Five building blocks take part. Project context loads the uploaded research documents and project instructions. MCP (Model Context Protocol) connections let Claude search Google Drive for recent competitor briefs and pull GitHub data. The competitive-analysis Skill supplies the analytical framework. In Claude Code, subagents execute: market-researcher gathers industry data while technical-analyst reviews technical implementations. Prompts then refine the work in conversation, for example "Focus especially on enterprise customers in healthcare".

The guide describes the result as an analysis drawing on multiple data sources while keeping context throughout the project.